**Reading the strings in a Kubernetes federation setup**

Workload Identity Federation (WIF) lets a pod in a self-managed Kubernetes cluster trade its projected service account token, a JWT signed by the cluster, for an Anthropic access token to the Claude API. Much of the setup can be checked by recognizing a few strings.

**Five variable names in the pod spec.** The Anthropic SDK gets its federation settings from these:

| Variable | Example value |
|---|---|
| `ANTHROPIC_IDENTITY_TOKEN_FILE` | `/var/run/secrets/anthropic.com/token`, where the projected token is mounted |
| `ANTHROPIC_FEDERATION_RULE_ID` | `fdrl_...` |
| `ANTHROPIC_ORGANIZATION_ID` | the organization's ID |
| `ANTHROPIC_SERVICE_ACCOUNT_ID` | `svac_...` |
| `ANTHROPIC_WORKSPACE_ID` | `wrkspc_...`, required when the rule covers multiple workspaces |

**`system:serviceaccount:<namespace>:<name>`.** Kubernetes writes the token's `sub` claim in this form. A federation rule is the Anthropic-side resource that decides which tokens map to an Anthropic service account. When its `subject_prefix` holds the whole value and does not end in `*`, it is pinned to one namespace and one service-account name. An example is `system:serviceaccount:inference:inference-worker`. A trailing `*` turns the value into a prefix match.

**`sk-ant-oat01-`.** An `access_token` that begins with these characters comes from an exchange that worked. The same response carries `expires_in`, which is counted in seconds.

**`Authentication failed`.** This message comes with HTTP status `401` and error type `authentication_error` when the exchange is refused. The wording is opaque and gives no cause, so parsing it for detail is wasted effort. The deny reason appears in the Claude Console on the authentication history page, `https://platform.claude.com/keys/workload-identity?tab=history`.